**Q: Checking my setup list for the Zoom Video SDK for Web: the JWT gets generated on my server, not in the page. Correct? Anything else I need?**

Correct. The `video-sdk/web` skill in the partner-built Zoom plugin for Claude describes the JWT token as a signature generated on the server side.

The skill names two other system requirements. The first is a modern browser: Chrome 80+, Firefox 75+, Safari 14+ or Edge 80+. The second is a set of Video SDK credentials, consisting of an SDK Key and Secret that you get from the Zoom Marketplace at https://marketplace.zoom.us/. With the browser, the credentials and the server-generated JWT in place, you have met all three system requirements that the skill lists.